When a finance user in Claude Cowork needs a financial variance split into the drivers that caused it, with written explanations and a waterfall analysis alongside, a ready-made skill covers the job. Period comparison and the structure of the commentary are built into it from the start. The skill is called `/variance-analysis`, and it comes with Cowork's Finance plugin.